**Every admin and owner is blocked by our Claude IP allowlist and nobody can open the settings. Are we stuck?**

Contact Anthropic support at support.claude.com and ask them to turn the allowlist off. For IP allowlisting, the beta feature that admits covered requests only from listed IP ranges, this is the final option, meant for when no admin or owner can reach the settings page.

First confirm the other routes are closed: reconnecting through a listed office network or VPN, finding an admin or owner on a listed network, or using the option that opens the settings page from any IP address. In Claude Enterprise, only owners and primary owners can change the list.